A property-management startup wants one-page digests of every lease its tenants sign, and a wrong end date or deposit amount in a digest would mislead the staff who rely on it. The developer has to pick a model before writing the first Claude API call.

Anthropic recommends beginning with Claude Opus 5.6, whose model ID is `claude-opus-5-6`. The reason is accuracy, which a legal summary cannot do without. Cost is the condition that changes the choice: when the documents are very long, or there are very many of them, a smaller model such as Claude Haiku 5.5 (`claude-haiku-5-5`) is worth a trial. The startup therefore builds on `claude-opus-5-6` first. If the backlog of leases grows until the bill becomes a worry, it tries the same leases on `claude-haiku-5-5`.